Placing instructions in `AGENTS.local.md`, `AGENTS.override.md`, or a `.agents/` directory has no effect in Claude Code, because none of them is read as instructions. The file that does get read, in v2.1.277 and later, is `AGENTS.md`. Within it, references to other files written as `@path` imports are expanded, and you can skip it by path or glob with the `claudeMdExcludes` setting. A subagent that begins without project instructions also begins without any `AGENTS.md` content.